**Must an EKS pod call STS to authenticate to the Claude API?**

*Our services run on EKS, and I heard every AWS workload has to use `GetWebIdentityToken` for Workload Identity Federation.*

STS is the recommended path, but EKS pods have an alternative. Kubernetes natively projects an OIDC-compatible service-account token into the pod, and the Anthropic SDK can read that token from a file path, so the STS call is skipped. Underneath, this is the same mechanism as Workload Identity Federation with Kubernetes.

The projected-token path saves two AWS configuration steps compared with the `GetWebIdentityToken` path. Its limit is that it functions only inside a pod. If one integration has to cover Lambda, EC2 or ECS as well as EKS, the STS path does that.